How you phrase a large refactor matters if you want Claude Code to run it in parallel. Rather than walking through the change one file at a time, state the full job in one message, such as "update every API call in src/ to use the new client". Claude can then spread the work across subagents, specialized agents that work in parallel without cluttering the main conversation.